Priya, a backend developer, built a research assistant in a notebook and wants to try it on her laptop before moving it to cloud infrastructure, without rewriting it for each place. Anthropic's claude-cookbooks repository covers this path. Its `claude_agent_sdk/hosting` directory takes the research agent from the notebook `00_The_one_liner_research_agent.ipynb` and deploys it through three tiers: local Docker, Modal and Kubernetes.

Tier 1, Local Docker, is where Priya starts, because it runs the shared container image on her own machine. The agent, the container image and the HTTP interface are the same across all three tiers, and only the operational machinery around the container changes. What she tests locally is therefore the same agent she would later run on Modal or Kubernetes. The notebook `07_Hosting_the_agent.ipynb` gives the full narrative.